To cut off all of a person's access and refresh tokens at once after they signed in with Claude using `offline_access`, send a revocation request with the latest refresh token, or with the access token that arrived in the same response. The choice of token matters: one that predates the person's last sign-in with `offline_access` won't have this effect. What the request ends is the sign-in connection, which this Beta Service establishes between the person and the app whenever a sign-in includes `offline_access`.